**I picked 20 eval inputs because that's what my lead can review over lunch. After this we'll tune the Claude app round by round against the score. Any problem?**

Possibly. Reviewability is one sizing criterion, and your plan adds a second. Tuning round by round is hill-climbing, and an eval used that way should also be sized against the change you hope to detect. The noise floor of a pass rate is about `1/sqrt(n·reps)`, where `n` is the number of cases and `reps` is the repetitions per case. Twenty cases run once give roughly ±22 points, so a ten-point gain would be lost in the noise. Decide what improvement you would act on, then choose cases and repetitions that can resolve it.